**Once we're on Enterprise Frontier Safeguards, Anthropic's reviewers still deal with anything that gets flagged, don't they? I hadn't planned on staffing that.**

That review moves to your organization. Enterprise Frontier Safeguards (EFS) is a beta Zero Data Retention offering for eligible organizations that use Claude's most capable models, and Anthropic Human Review is always off under it.

Automated safety monitoring, run by Anthropic, still checks the traffic and finds flagged cases, known as Safety Cases. Anthropic sends those Safety Cases to you. People at your organization receive them, investigate them, and respond to them, in place of reviewers at Anthropic. Review by your own team is one of the two parts that EFS includes, alongside customer-owned storage, so plan for someone to handle incoming Safety Cases.